**Q: Writing a runbook for locking down an agent's network access. Is updating the environment the final step?**

Add two more steps after it: start new sessions, and stop the ones that were already running. In Claude Managed Agents (beta), a session that is already running can keep the old limits until it ends, so tightening the environment doesn't guarantee that work in progress is restricted.

Suppose you change a cloud environment's `networking` from `unrestricted` to `limited`, or set `allow_package_managers` back to `false`. A session that began before the change can still have the wider access. Treat the lockdown as complete only once those earlier sessions are stopped.